**Q: I uploaded a ZIP with a bunch of plugins to Claude for Government, and one that appears in its marketplace listing never got added. Its entry points to a different repository. I figured it would be fetched for me?**

It won't be fetched. A file that holds several plugins is a marketplace archive, and Claude for Government adds only plugins whose files are packaged inside that archive. An entry in the marketplace listing that points to a plugin hosted elsewhere is skipped.

In a marketplace archive, each plugin sits in its own subdirectory, and the marketplace listing points at those subdirectories. When you upload the archive through **Add plugins** on the **Plugins** card, you select which of its plugins to add.